A law firm associate installs a new tool late in the day, skips the setup questions, and asks it straight away to check a proposed brand name. Instead of results, he is told to finish setup first.

This is intended behavior in the IP Counsel Plugin from Anthropic's claude-for-legal repository. Every skill in it begins by reading the practice profile, the document that records the user's enforcement posture, portfolio and approval matrix. When a skill finds placeholders there, it stops and directs the user to run the first-run interview:

```
/ip-legal:cold-start-interview
```

The plugin offers no generic fallback. Its README gives the reason: "a generic IP posture is worse than no posture." The interview is conversational and takes ten to fifteen minutes, and it writes the populated profile that the skills need before they proceed.